**Still failing after adding proxy or CA variables (Claude Desktop over SSH)**

To find out whether newly added proxy or CA certificate variables fixed a Claude Desktop SSH session on a Linux remote machine, first send the same message to Claude again. A second failure calls for a new session. Should that fresh session also fail, look for a different file on the remote machine that sets a proxy or CA variable, in addition to the `~/.claude/settings.json` file that you edited.